`contentType:` is a named argument that states the content type of a file bound for the Claude Files API. In the Anthropic PHP SDK it is accepted by both `FileParam` methods used for uploads: `fromResource()`, which wraps an open file handle, and `fromString()`, which wraps content in memory. A text file uses `'text/plain'`. Either result goes to the `file:` argument of `$client->files->upload()` in SDK 0.43.0 or later.

```php
use Anthropic\Core\FileParam;

$fromDisk = FileParam::fromResource(fopen('upload_me.txt', 'r'), contentType: 'text/plain');
$fromMemory = FileParam::fromString($content, 'name.txt', contentType: 'text/plain');
```